# Writing the setup text that customers read before they link

An app that uses Linked billing (Claude Platform OAuth, beta) sends each customer to an approval page, where they link their organization so that the app can bill Claude API usage to it. Your own setup screen should describe that page accurately, and the description depends on the app's status.

Start with vocabulary. The spend cap is the ceiling on what your app can bill a customer each month, but the approval page labels it a monthly spend limit, so use that phrase.

**Copy for an app that is in testing, in review, or not approved:**

> You'll be asked for a monthly spend limit. It's required. The field starts at $50 USD, which is also the highest amount you can choose. You can't skip the limit or remove it later while the app has this status.

**Copy for a live app:**

> A monthly spend limit is optional. The field starts empty, and there's no practical maximum. To link with no limit, choose **Continue without a limit**. A limit can also be removed later in the Claude Console.

Address the text to more than one reader. The rules bind the person who links and also the customer's Admin and Billing members working in the Console, so an administrator can't remove a cap that the linker was required to set until the app is live.

Two groups need an extra sentence. Tell former testers that going live doesn't lift their cap: the saved amount stays until they raise or remove it. Tell established customers that a review of a change to the live app, or a rejection of it, leaves their setting alone, including a cap above $50 USD or no cap.